`materiality-filter` is the worker in Reg Monitor, a Claude Managed Agent template in Anthropic's claude-for-legal repository, that triages regulatory items. It reads `## Materiality threshold` in the team's regulatory-legal configuration, which defines three tiers: always material, review-worthy and FYI. The README stresses that this threshold is the team's own calibration, not law, and should be rechecked before scheduled runs are enabled. Set too low, it floods the digest. Set too high, it misses obligations with deadlines. If it is stale, the triage is stale too.